# Questions from TypeScript developers running Claude Agent SDK sessions in pipelines

**How does a pipeline step branch an existing session?**

A session is the saved conversation history of an agent run, and a fork is a new session started from a copy of it. In the TypeScript SDK, set `resume` and `forkSession: true` together, and read the fork's ID from the `init` system message:

```typescript
let forkedId: string | undefined;

try {
  for await (const message of query({
    prompt: "Instead of JWT, outline how OAuth2 would work for the auth module",
    options: { resume: sessionId, forkSession: true, maxTurns: 5 }
  })) {
    if (message.type === "system" && message.subtype === "init") {
      forkedId = message.session_id;
    }
  }
} catch (error) {
  console.error(`Session ended with an error: ${error}`);
}
```

**Why is the loop inside `try`/`catch`?**

After yielding an error result, a single-shot `query()` throws in TypeScript, and it raises in Python. When the failure is an error result, `forkedId` has already been captured by the time the exception arrives. Connection and process failures produce no result message at all.

**The next step runs on a different worker. Can it resume the session?**

Session files stay on the machine that wrote them, so the worker needs access to the transcript. A `sessionStore` adapter (`session_store` in Python) has the SDK mirror transcripts to your own backend, from which another host can resume. Because the lookup key for the store comes from the working directory, run the later step from a `cwd` that matches the first run's.

**Is resuming necessary for multi-step pipelines?**

It is not. A step can save what matters, such as analysis output, decisions and file diffs, as application state. The following step starts a fresh session and includes those results in its prompt. Compared with moving transcript files around, this is often the more robust design.